monday.com ships Claude inside its product, where it reaches users who have never written code. This account comes from the description of "Building AI-native at enterprise scale: monday.com, Doctolib and Delivery Hero," a session at Code with Claude London. Of the three bets on Claude that the description lists, monday.com's is the one placed in the product itself and delivered to the product's users.